**Q: I'm keeping a list of hook events for our Claude Agent SDK for TypeScript project, and a teammate mentioned `Interrupt` and something about skill shell commands. Are those real events, and which versions have them?**

Both are real hook events, meaning named points in a session that a hook can be attached to. They arrived in separate releases of the SDK:

- Version 0.3.332 added `PreSkillShellCommand`, together with its input and output types.
- Version 0.3.335 added `Interrupt`, together with the `InterruptHookInput` type.

An SDK older than 0.3.332 has neither event. Versions 0.3.332 through 0.3.334 have `PreSkillShellCommand` but lack `Interrupt`, so a project that wants both needs 0.3.335 or newer.